After a model swap away from Claude Opus 5, a team sees some Claude API calls fail with a 400 and the rest run at a lower effort. On Claude Opus 5.5 and Claude Opus 5.6, the failures come from `thinking={"type": "disabled"}`, a value that worked on Opus 5 as long as effort was `high` or lower and is rejected on the newer two. The lower effort comes from a changed default, `medium` in place of Opus 5's `high`. Restoring it means setting `output_config.effort` explicitly.